Before handing out credentials, the sign-in service at Lukas's hotel-management company calls a slow legacy system, and it sends nothing back until that work finishes. The service also sits behind a gateway run by another team. Hotel staff connecting the company's remote MCP server to Claude often see the connection fail.

Claude waits up to 10 seconds for the OAuth token endpoint and up to 30 seconds for refresh token requests, and it counts a late response as a failure. When a token endpoint depends on slow downstream calls, two things need attention:

1. Return the HTTP response headers and body without buffering behind upstream work.
2. Check that any reverse proxy, API gateway, or WAF (web application firewall) in front of the endpoint isn't holding the response.

Lukas handles the first in his own code and asks the gateway team to verify the second.